**Q: My understanding is that the Claude Agent SDK pastes CLAUDE.md into the system prompt. Correct?**

No. CLAUDE.md leaves the system prompt unchanged. The SDK injects the file's content into the conversation as project context.

Claude Code delivers it as a system reminder, a message it adds to the conversation during a session, and introduces it with a line telling Claude that the instructions override default behavior. In a logged request, look for it in the `messages` array.

If you pass your own string as `systemPrompt`, add a sentence explaining that system reminders come from the application rather than the user. The `claude_code` preset, the Claude Code CLI's prompt, has such a sentence, and your string replaces the whole preset.